Strategic recommendations are what executives should receive once the findings of an AI pilot have been synthesized. Quantitative metrics go into that presentation together with qualitative feedback, for example testimonials from users and accounts of specific use cases. The meeting meant for this happens once a quarter, and Anthropic's Enterprise AI Transformation Guide calls it the quarterly executive briefing.